Servers stay up while the sandbox side goes down when you reroute the dispatcher, the sandbox manager of self-hosted Claude Managed Agents on Kubernetes, ahead of an upgrade from 0.16.0 or earlier. With the servers still answering, you can test the replacement proxy or address by reading a session over it, and any result other than `200` means you should not proceed yet. To get into that state, with the dispatcher and its sandboxes halted, work through "Stop running work" up to and including its third step.